**Q: I assumed that in plugin-dev's self-documenting command template all the documentation gets packed into the YAML at the top. Is that how it's laid out?**

No. The template in the plugin-dev plugin's command-development skill arranges a Claude Code slash command file in three layers. YAML frontmatter comes first, with fields such as `description`. Detailed documentation follows in a separate HTML comment block, between `<!--` and `-->`. Last is the command implementation, which holds the prompt content, explains what will happen, guides the user through the steps and provides clear output. Abridged, the template looks like this:

```markdown
---
description: Clear, actionable description under 60 chars
---

<!--
COMMAND: command-name

PURPOSE:
Detailed explanation of what this command does and why it exists.
-->

# Command Implementation

[Command prompt content here...]
```